"The new model is worse at finding bugs," reads the bug report from a fitness-tracker app team. Their review bot caught fewer known defects after moving to Claude Sonnet 5. Its prompt, written for an earlier model, was left untouched:

```text
Be conservative. Don't nitpick. Only report high-severity issues.
```

Recall, the share of real bugs that get reported, can drop in exactly this setup. Claude Sonnet 5 might follow such wording more faithfully than earlier models did. It may examine the code just as thoroughly, identify the bugs, and then withhold the ones it judges to be below the stated bar. The drop is therefore likely a harness effect, meaning it comes from the prompt and setup around the model, not a capability regression. The team should rewrite those conservative lines before drawing conclusions about the model.